**The `project` scope for subagent memory in Claude Code**

`memory: project` in a Claude Code subagent's frontmatter gives that subagent a persistent directory at `.claude/agent-memory/<name-of-agent>/`, which survives across conversations. It is the recommended default among the three scopes (`user`, `project` and `local`) because what the subagent learns can be shared through version control. The `memory` field belongs to auto memory, so it has no effect when auto memory is turned off with the `autoMemoryEnabled` setting or `CLAUDE_CODE_DISABLE_AUTO_MEMORY`.

```yaml
---
name: code-reviewer
description: Reviews code for quality and best practices
memory: project
---
```